**`GetSharePipe()`**

`GetSharePipe()` is a method on a user object (`IZoomVideoSDKUser`) in the Zoom Video SDK for Linux. It returns the pipe through which an app receives that user's raw screen share. Using it follows the same pattern as the video pipe: call `subscribe` with a resolution and a delegate, the object that receives the data callbacks. The Zoom plugin's example subscribes at `ZoomVideoSDKResolution_1080P` with a `ShareDelegate`.

```cpp
IZoomVideoSDKUser* user = /* get from session */;
IZoomVideoSDKRawDataPipe* sharePipe = user->GetSharePipe();
sharePipe->subscribe(ZoomVideoSDKResolution_1080P, new ShareDelegate());
```